A junior engineer at a game studio needs his Claude Code cloud session to reach an asset server that is being blocked. He opens the team's common environment in the environment selector to add the domain, but nothing can be edited. He suspects a browser glitch and reloads twice.

The behavior is intended. An organization-shared cloud environment opens read-only in the environment selector, so he can't change its network access there. The self-service steps for editing an allowlist apply only to a person's own environments.

For the shared one, an Owner has to make the change from the **Cloud environments** page in admin settings at https://claude.ai/admin-settings. He sends an Owner the asset server's domain and the name of the shared environment, and asks for the host to be allowed.